**From raw event to printable text in an async Java callback**

A callback that should output only the words of a Claude reply cannot stop at the event object it receives. With the Anthropic Java SDK it has to reach the content block delta event, then the text delta within it, and finally the text itself. Starting at a `RawMessageStreamEvent`, those three moves are written `event.contentBlockDelta()`, `deltaEvent.delta().text()` and `textDelta.text()`. Note that `text()` appears twice, once to get the delta and once to get what you print.

```java
client.async().messages().createStreaming(params) // params: MessageCreateParams
    .subscribe(event -> event.contentBlockDelta().stream()
        .flatMap(deltaEvent -> deltaEvent.delta().text().stream())
        .forEach(textDelta -> IO.print(textDelta.text())));
```